Reviewing a colleague's code for a loan-amortization explainer, a developer spots a Messages API call holding only a model, a token limit and the messages. She assumes that Claude will answer without any working-out and starts drafting a bug report.

The call is probably fine. In the Messages API, thinking (Claude's reasoning before it answers) is on by default, with no `thinking` field required. Claude thinks when a request calls for it, and the response leaves out the text of that reasoning by default, which makes it easy to miss.

Defaults do vary by model. Where thinking is off by default, the request must set `thinking` to turn it on. This Python call to Claude Opus 5.6 states the setting explicitly:

```python
response = client.messages.create(
    model="claude-opus-5-6",
    max_tokens=16000,
    thinking={"type": "adaptive"},
    messages=messages,
)
```